**Design note: what makes an unattended eval hill-climb trustworthy**

The `/claude-api hillclimb` workflow edits a Claude-powered app over many rounds and scores each edit on a fixed eval. Several design choices let the owner step away while it runs.

**Agreement comes before edits.** The owner approves a scope table, a decision on who applies changes and a brief approach paragraph before any file is touched. That sign-off replaces constant check-ins. Per-round diff approval is recommended for customer-facing copy, for legal, medical or regulated content, and for anything a human must own.

**Rounds go to measurable changes.** An example approach reserves rounds for edits that can rise above the noise floor, the score variation that the eval shows on its own. A rewritten section or a new rule qualifies, and a reworded line does not. Early rounds vary the lever among tool descriptions, the system prompt and `effort` to locate the headroom.

**Evidence is complete, but the analyzer's view is limited.** In the default layout, `baseline/` stores `results.jsonl` (an object per case and rep), `summary.json` (the variant's header) and `traces/<id>_rep<k>.json` for all cases. The analyzer that proposes changes sees only the train cases' traces. A team with its own results layout from an earlier eval keeps it, provided each run captures transcript, `model`, `usage` and grade dict from one and the same model call.

**Progress is readable.** The model rewrites `narrative.md`, a running executive summary, after each round. `metrics.md` explains each metric in free-form markdown that the full viewer renders, and `_state.json` holds the loop state along with the report config.